**Our thumbnails and product shots never go above about 1000 px square. Will their token counts jump if we upgrade to a newer Claude model?**

At those sizes the counts stay put. Claude has two resolution tiers: high-resolution for Claude 4.7 and later models (such as Claude Opus 5.6) and standard for all others (such as Claude Haiku 4.5). These sizes fit inside both, so neither tier resizes them and the number of visual tokens (28×28-pixel patches) matches:

- 200x200 px: 64 tokens
- 1000x1000 px: 1,296 tokens
- 1092x1092 px: 1,521 tokens

Your bill can still change, since cost is the token count multiplied by the per-token input price of whichever model you call.